Late results, the `tool_result` blocks that follow an earlier result of the same async call, depend on history in the Claude Messages API. The call and its results have to be in the request's `messages`. Two common ways to lose them are trimming the history and dropping the messages before a `compaction` block. Put the missing messages back from your own copy, including both the call and its results. If no copy exists, drop every result of that call.